**`allowedEgressHosts` changes that wait for a restart**

A change to `allowedEgressHosts`, the egress allowlist of Claude Desktop on third-party (3P), can be held until the app restarts when the configuration comes from the Enterprise Admin Console or a bootstrap server. In Claude Desktop 20.3155.0 or later, this happens if another changed setting needs a restart; the new list waits along with it, and a removed host stays open until then. Before version 20.3155.0, every change to the list from those two sources waits for the restart.